**Workflows are opt-in, right? We never enabled them, so our `multiagent_20261001` agent can't start runs.**

It's the reverse. On the `multiagent_20261001` type in Claude Managed Agents (beta), dynamic workflows are on by default, so an agent whose config never mentions `workflows` has them enabled. Since a workflow run puts many agents to work and each one uses tokens, that matters when you're keeping cost down. Turning them off takes an explicit member. In Python:

```python
multiagent = {
    "type": "multiagent_20261001",
    "subagents": {"type": "enabled", "predefined_agents": [{"type": "self"}]},
    "workflows": {"type": "disabled"},
}
```

To switch them on later, write `{"type": "enabled"}`, add a `system` prompt line that says when to start a run, and give the session a budget.